Regulatory requirements, risk management and operational resilience are the three concerns that Anthropic says a financial institution must plan for when it deploys Claude-powered agents on AWS. To structure that work, Anthropic proposes moving in three phases. An institution first proves value with a pilot, then expands strategically, and finally scales across the enterprise. This roadmap appears in Chapter 6 of Anthropic's financial services guide to building autonomous AI agents.